`actor.id`, `actor.email_address`, and `actor.groups` describe the user behind an Inference hooks prompt frame, the body Anthropic sends to an AI security server before inference (Claude Enterprise only). The enclosing `actor` object is the principal the request is attributed to, discriminated on `type`:

```json
{
  "type": "user",
  "id": "user_01AbCdEfGhIjKlMnOpQrStUv",
  "email_address": "alice@example.com",
  "groups": [{ "name": "Finance" }]
}
```

Any of the three user fields can be null. The `id` is a tagged identifier that stays stable across requests for the same account.